Every few weeks someone joins or leaves the field engineering department at Yuki's company, and each time she updates the member list of their shared Claude project by hand. Last month she forgot a new hire for days.

Sharing the project with a group, instead of adding each member individually, removes that chore. This option requires a Claude Enterprise plan and is currently in beta, and an admin first needs to turn on "Share projects with this group" in the group's visibility settings.

Access then follows group membership. Members who join the group later get access automatically. Members who leave the group lose access to projects shared through it, unless they have access another way. Yuki should also know that deleting a group removes its access to any projects shared with it.